**I'm writing a small HTTP wrapper around the Claude API's Create Tunnel Certificate call. Which Anthropic headers must I send, and which can I skip?**

For `POST /v1/tunnels/{tunnel_id}/certificates`, the one you can't leave out is `anthropic-beta` with the value `mcp-tunnels-2026-06-22`, because the Tunnels API is in research preview. Two others are accepted as optional strings: `anthropic-version` and `anthropic-workspace-id`. A typical curl call includes lines such as these, next to its `Content-Type` and `Authorization` headers:

```
-H 'anthropic-version: 2026-10-21'
-H 'anthropic-beta: mcp-tunnels-2026-06-22'
```

Since a research preview API may change without a deprecation period, keep these values easy to update in your wrapper.